**Installing the bioRxiv integration in Claude Code**

The bioRxiv integration, which provides access to bioRxiv and medRxiv preprints, is installed in Claude Code with two commands. The first adds the `anthropics/life-sciences` marketplace and the second installs the plugin from it:

```
/plugin marketplace add anthropics/life-sciences
/plugin install biorxiv@life-sciences
```

After running them, restart Claude Code. Then verify that the server is connected:

```
/mcp
```